Converting a record from a search index into something Claude can cite means supplying its origin, a descriptive heading and its body text. In the Claude API, the origin goes in the string `source`, the heading in the string `title`, and the body in `content`, which is an array of text blocks. A `type` of `"search_result"` completes the four required fields of a search result block. This example also adds the optional `citations` object:

```json
{
  "type": "search_result",
  "source": "https://docs.company.com/troubleshooting",
  "title": "Troubleshooting Guide",
  "content": [{"type": "text", "text": "If you encounter timeout errors, first check the configuration settings."}],
  "citations": {"enabled": true}
}
```